Coaches at a tutoring company were asked to email the browser address of their claude.ai projects, each a bundle of chats. The developer intends to cut the identifier out of every link and use it to attach department codes.

Those identifiers are the wrong ones. A project that bundles chats is a classic project, and Claude Enterprise project tags (Admin API in beta for eligible organizations) address it by an ID that starts with `claude_proj_`, such as `claude_proj_01KGp4eZNug9ri4kE35RSppq`. That ID isn't the one in the project's claude.ai URL.

Three places supply it: a CSV export in claude.ai, the Analytics API and the Compliance API. For the Analytics API, the Enterprise Admin API key needs the `read:analytics` scope. A scope can't be added to a key later, so the developer should ask the primary owner for it when the key is created. Copying from a URL works only for projects in the new projects experience.